**Which calls the MCP Inspector's latency and throughput thresholds count**

`--load-max-p50`, `--load-max-p95`, `--load-max-p99` and `--load-min-throughput` judge only the successful calls of an MCP Inspector load run. A run in which half the calls fail instantly therefore cannot pass on the speed of those failures. If no call succeeded at all, there is no latency to compare with the limit, and the run fails.